**Glossary: terms in the availability and data handling of Claude prompt caching**

**Prompt caching.** A Claude Platform feature that lets the API resume from a specific prefix of a prompt, reducing processing time and cost for prompts with consistent elements.

**Available.** The status of prompt caching through the Messages API. It holds for all models on the Claude API, Claude Platform on AWS, Amazon Bedrock, Amazon Bedrock (bedrock-runtime), Microsoft Foundry, and Claude Models on Google Cloud in both its Anthropic managed and Google managed forms, seven platforms in total.

**Zero data retention (ZDR).** Prompt caching is eligible for it, with restrictions that apply to Covered Models. Under this handling, neither the prompts nor Claude's outputs are stored.

**HIPAA readiness.** A second program for which prompt caching is eligible.

**`/v1/messages`.** The endpoint listed as applicable for prompt caching's ZDR and HIPAA eligibility.

**KV cache representation.** The key-value form of cached content. It is held in memory for the cache TTL.

**Cryptographic hash.** The basis of a cache key, computed from the prompt up to the cache control point. Hashes are also held in memory for the TTL.

**TTL.** The lifetime of a cache entry, with a minimum of 5 minutes (standard) or 1 hour (extended). Once it expires, the KV representations and hashes are deleted promptly, though not immediately.